Tomás, a data engineer on a Windows laptop, often has Claude kick off a lengthy test run before lunch. More than once he came back to find that the app had updated itself and the run had died halfway. His workaround was to sit and watch the screen until the job finished.

Claude Desktop v19.56994.1 (2026-12-22) addressed this. The release changed how Claude starts long jobs in local Code sessions on Windows, meaning sessions in the Code tab that run on the computer itself. Because of the new way of starting them, automatic updates wait for those jobs instead of ending them.

Tomás gets the behavior by running v19.56994.1, and he can drop the screen-watching. The change was announced for Windows and for local Code sessions only.